At an architecture firm, administrator Olek worries about overcorrecting. If his vetting code for Claude Code extensions breaks and blocks everything, the firm's own approved tools would vanish along with the staff's.

One line in his JavaScript policy mod prevents that. A mod is a plugin that runs code inside Claude Code; a policy mod's `plugin.register` hook decides whether other mods load, and a `.catch` handler runs when that check (here `checkMod`) throws:

```javascript
on('plugin.register', checkMod).catch(async ($, e, next) => {
  if (e.tier !== 'user') return next(e)
  if (e.provides && !next.called) return next({ ...e, provides: { ...e.provides, modules: [] } })
  return { refuse: 'Acme policy check failed, so this mod was not loaded' }
})
```

`e.tier` is `prepend`, `user`, `append` or `builtin`, and every mod a person installs is `user`. The tier test passes all others to `next(e)`, so built-in mods and those the organization lists still load. `e.provides` needs v2.1.326 or later, and the handler isn't dependable when the check exceeds its time limit.